A working directory that lacks a task list or a dashboard gets them from two different places when Anthropic's productivity plugin is initialized. The dashboard file is a copy, taken from `${CLAUDE_PLUGIN_ROOT}/skills/dashboard.html` and placed in the current directory as `dashboard.html`. The task list, `TASKS.md`, is written fresh using the standard template that the task-management skill defines. Each action happens only when the file is absent, and both are instructions given to Claude by the plugin's `start` skill.